**Q: Suppose a long session on Claude Fable 5.2 drops back to Claude Opus 5. Does the request fail on the thinking blocks, and do I pay for them?**

No on both counts. Claude Opus 5 can't read thinking blocks written by Claude Fable 5.2, so the API removes them before the model receives the conversation. The request succeeds, and you aren't billed for the dropped blocks. What you lose is context: turns after the switch run without Claude Fable 5.2's reasoning.

The opposite direction loses nothing. Claude Fable 5.2 does read Claude Opus 5's thinking blocks, so a conversation that starts on `claude-opus-5` and continues on `claude-fable-5-2` keeps its earlier reasoning.